**Just got my Claude Duet invite and I'm staring at an empty thread. What kinds of things do people ask it?**

Everyday requests in plain language work well with the Claude Duet research preview. For inbox cleanup, try "Clear out anything in my inbox that I don't need to read." For billing, there's "Check Stripe for unpaid invoices and draft reminder emails for me to approve," which uses the Stripe connector. For meeting preparation, you could say "Pull together a brief on this company before my 2 pm meeting." Claude Duet is designed to ask before it deletes anything or sends a message. It's offered on Pro, Max, and Ultra plans in the US, India, Indonesia, Brazil, and Japan.